Once a prompt gets good results in Claude in Chrome, the Google Chrome extension available on paid plans, there's no need to write it out again. Saving it makes it reachable by typing "/" in the chat, and choosing it there applies those instructions at once. These saved prompts are called shortcuts. The extension settings are where you change or remove them, and scheduling one automates a task that recurs.